**Q: I've been an MCP Member for six months now, so I get promoted to Maintainer automatically, right?**

No. On the Model Context Protocol Contributor Ladder, every timeline is a floor, and reaching it does not trigger a promotion. Advancement is discretionary. Six months as a Member is the least time you need before becoming a Maintainer, and you would still have to meet the other requirements, be sponsored by one Maintainer or Core Maintainer, and be approved by Core Maintainers. The same reading applies to the 2-3 months of active participation listed for Member. Exceptions are possible, but each one needs Core Maintainer approval together with a written rationale.